A translator's automation script has received a response from Claude that stopped, and he wants the script to check whether that stop came with a token.

The beta Messages API of the Claude API reports this in `BetaStopDetailsResumption`, which has two forms. `BetaResumptionAvailable` means the stop has a token. `BetaResumptionUnavailable` means it has none, and looks like this:

```json
{"type": "unavailable"}
```

Refusal stops have their own type with a different first member:

```
BetaRefusalStopDetailsResumption = BetaResumptionAvailableOnOtherModel or BetaResumptionUnavailable
```

His script therefore needs to recognize three types in all. `BetaResumptionUnavailable` appears in both unions. `BetaResumptionAvailable` belongs to the general one, while for a refusal the alternative to unavailable is `BetaResumptionAvailableOnOtherModel`.